Generating a `stackhawk.yml` config and then launching a scan are two tasks that a Claude Code plugin takes on for HawkScan users. Scans can go through either of two paths, Docker or the command-line interface (CLI). The plugin whose Claude marketplace listing describes these abilities is StackHawk HawkScan, which brings HawkScan's dynamic application security testing (DAST) into Claude Code.